**Q: New to this. We just enforced our Claude Approvals policy and I was told to "rerun" it on open PRs. How, and on which ones?**

You rerun it with a comment on the GitHub pull request. Wait five minutes after merging the change that deleted `mode: observe` from `.claude/approvals.yml`. Then look for open pull requests whose **Claude Approvals** check title starts with **(observe mode)** or **Observe mode ended**, and post this on each one:

```text
@claude approvals rerun
```

A pull request from a fork takes extra care: read the change first, and add the latest commit's full SHA to the comment. Until a pull request has been rerun, it can keep a check that GitHub counts as passing, so keep it out of the merge queue.